# Anatomy of a Claude Messages API response

A successful call to `POST /v1/messages` on the Claude API returns status 200 and a message object. This passage describes that object as it appears in the example response of the beta API reference.

Three fields identify the object. The `type` is `"message"`, the `role` is `"assistant"`, and the `id` begins with `msg_`, as in `msg_013Zva2CMHLNnXjNJJKqJ2EF`. The generated output is in `content`, and `model` names the model, here `claude-opus-5-5`. Next come `stop_reason`, with the value `"end_turn"` in the example, `stop_sequence` and `stop_details`. The remaining top-level fields are `usage`, `container`, `context_management`, `diagnostics`, `incomplete_content` and `input_transformations`.

The `usage` object is the largest of these. It reports `input_tokens` and `output_tokens`, with `thinking_tokens` nested under `output_tokens_details`. Its cache fields are `cache_creation_input_tokens`, `cache_read_input_tokens` and a `cache_creation` object holding `ephemeral_1h_input_tokens` and `ephemeral_5m_input_tokens`. A `server_tool_use` object holds `web_fetch_requests` and `web_search_requests`. Also inside `usage` are `iterations`, `fallback_credit`, `inference_geo`, `service_tier` and `speed`.

Two smaller objects look like this in the beta example:

```json
{
  "container": {
    "id": "container_011CpZohnwH4vuy7gazohgSP",
    "expires_at": "2019-12-27T18:11:19.117Z",
    "skills": [{"skill_id": "pdf", "type": "anthropic", "version": "latest"}]
  },
  "context_management": {
    "applied_edits": [
      {"cleared_input_tokens": 0, "cleared_tool_uses": 0, "type": "clear_tool_uses_20250919"}
    ]
  }
}
```

The `container` object consists of an `id`, an `expires_at` timestamp and a `skills` list. The `context_management` object carries `applied_edits`, a list whose example entry has the type `clear_tool_uses_20250919` and the two counts `cleared_input_tokens` and `cleared_tool_uses`.